A local copy named `results.csv` can be produced from nothing more than a Claude Files API file ID. The C# program opens a `FileStream` for the destination and copies the downloaded body into it. With the Anthropic C# SDK 12.41.0 or later and no beta header, that body is the `Stream` obtained by calling `ReadAsStream()` on the `HttpResponse` that `client.Files.Download` returns.

```csharp
AnthropicClient client = new();

using var response = await client.Files.Download("file_011CNha8iCJcU1wXNR6q4V8w");
await using Stream source = await response.ReadAsStream();
await using FileStream destination = File.Create("results.csv");
await source.CopyToAsync(destination);
```